**How does an organization actually request Claude Mythos 5.1, and what do we end up with if we're verified?**

You request it by applying to one of Anthropic's verification programs, choosing the program that covers your use case. The Cyber Verification Program is one example. Claude Mythos 5.1 is available only to organizations that have been verified this way.

What a verified organization receives is the same model as Claude Fable 5.1. Specifications and pricing do not differ between the two: Claude Mythos 5.1 has a 1M-token context window, a maximum output of 128K tokens, and prices of $10 per million input tokens and $50 per million output tokens. On the Claude API its model ID is `claude-mythos-5-1`.